The good-faith-belief step, Step 4 of send mode in the ip-legal takedown skill (Anthropic's claude-for-legal repository), puts four checks to the sender of a DMCA notice. Has the sender confirmed that the work is theirs, or that an exclusive license gives them takedown authority? Have they confirmed that the use is not licensed by a prior deal, an implied license or a Creative Commons grant that would cover it? Have they considered fair use? Have they reviewed the accused content directly rather than just a report about it? Yes on all four makes the belief colorable. Any no means pause.